**Q: I've run `/pre-meeting` in Claude for Financial Advisors for a few quarters, and my BlackRock Advisor Center library now has a pile of dated portfolios for the same family. That's leftover clutter from a bug, isn't it?**

No, it is intended. The `/pre-meeting` skill in Anthropic's Claude for Financial Advisors plugin treats each saved portfolio as the ground truth that a given prep's figures were computed against. The skill's position is that the portfolio analytics platform is not a system of record and that its portfolios are point-in-time artifacts by design. One saved portfolio accumulating per prep is therefore, in the skill's words, "intended behaviour, not mess to clean up." Each dated entry shows which holdings stood behind that meeting's analytics.